Running a chess club's online nights, Amara wants her Linux bot to log when it enters and exits the session, note any failure, and keep track of who comes and goes.

These events all reach the Zoom Video SDK's main delegate, `IZoomVideoSDKDelegate`. The Zoom plugin's Video SDK Linux guide in Anthropic's knowledge-work-plugins repository gives the signatures:

```cpp
virtual void onSessionJoin() override { }
virtual void onSessionLeave() override { }
virtual void onError(ZoomVideoSDKErrors errorCode, int detailErrorCode) override { }
virtual void onUserJoin(IZoomVideoSDKUserHelper*, IVideoSDKVector<IZoomVideoSDKUser*>*) override { }
virtual void onUserLeave(IZoomVideoSDKUserHelper*, IVideoSDKVector<IZoomVideoSDKUser*>*) override { }
```

The first three are session callbacks, and `onError` carries both an error code and an integer detail code. The two user callbacks receive the user helper and a list of users, so Amara's attendance code handles a vector of players in each call.